**Briefing: What Each `IZoomVideoSDKDelegate` Callback Receives**

*Context.* The Zoom plugin in Anthropic's knowledge-work-plugins repository (partner-built/zoom-plugin) is a Claude plugin that helps plan, build and debug Zoom integrations. Its Video SDK Linux guide states that every feature follows three steps: get the singleton or helper, implement the delegate, then subscribe and use. This briefing covers `IZoomVideoSDKDelegate`, the main C++ callback interface in the second step, grouped by argument shape. The interface has many more callbacks than those listed here.

*No arguments.* `onSessionJoin()` reports that the session was joined, and `onSessionLeave()` reports that it was left.

*Two codes.* Failures are reported through `onError(ZoomVideoSDKErrors errorCode, int detailErrorCode)`.

*A helper and a list of users.* Four callbacks share this shape, with the list typed as `IVideoSDKVector<IZoomVideoSDKUser*>*`. A helper is the SDK object for a given feature, and the one passed depends on the event:

- `onUserJoin` and `onUserLeave` receive an `IZoomVideoSDKUserHelper*`.
- `onUserVideoStatusChanged` receives an `IZoomVideoSDKVideoHelper*`.
- `onUserAudioStatusChanged` receives an `IZoomVideoSDKAudioHelper*`.

*A helper, one user and an action.* Screen sharing departs from the list shape. `onUserShareStatusChanged` is given the `IZoomVideoSDKShareHelper*`, a single `IZoomVideoSDKUser*` and an `IZoomVideoSDKShareAction*`.

*Raw audio data.* Two callbacks deliver an `AudioRawData*` to this same delegate. The mixed version carries only the data, and the one-way version, which delivers per-user audio, adds the user:

```cpp
virtual void onMixedAudioRawDataReceived(AudioRawData* data_) override { /* Mixed audio data */ }
virtual void onOneWayAudioRawDataReceived(AudioRawData* data_, IZoomVideoSDKUser* pUser) override { /* Per-user audio */ }
```

*Main distinction.* Code handling user, video status or audio status events works with a vector of users, while share status and one-way audio handlers each work with one user pointer.